Kenji, a freelance IT consultant, is wiring up Google logins to Claude for a client's marketing agency. He has created the app in Google and now faces a screen asking where to send sign-ins and how to identify each user.

That screen is the service provider details step of the custom SAML app named "Claude," part of Google Workspace single sign-on for Claude Team plans, Enterprise plans, and Console organizations with a parent organization. Four values go in:

- **ACS URL**: copied from the WorkOS setup flow in the Claude organization's settings
- **Entity ID**: copied from the same WorkOS flow
- **Name ID format**: EMAIL
- **Name ID**: Basic Information > Primary email

After entering them, Kenji clicks "Next." Name ID moves off Primary email only in a special case, an email domain change without directory sync, where it points to a custom attribute instead.